# Capacity and Ambition in the roadmap-update Skill

Anthropic's product-management plugin, published in the GitHub repository anthropics/knowledge-work-plugins, includes a skill called roadmap-update, which guides Claude in creating, updating and reprioritizing product roadmaps. One part of its guidance concerns the gap between capacity, meaning the amount of work a team can actually do, and ambition, meaning the amount of work its roadmap promises.

The skill's starting position is that when commitments on the roadmap exceed capacity, something must give. It rules out one tempting response, which is to pretend that people can do more than they can. The remedy it prescribes is cutting scope.

The skill also regards roadmaps as zero-sum against capacity, so any work that is added has to displace other work. When a user asks to put a new item on the roadmap, Claude is instructed always to ask "What comes off?" or, alternatively, what moves to make room.

Reliability matters more than volume in this guidance. The skill holds that committing to fewer things and delivering them reliably is better than overcommitting and disappointing. It also tells Claude to flag capacity issues early: if the roadmap contains more work than the team can handle, Claude should say so.

The skill has a particular view of what a roadmap is for. It describes a roadmap as a communication tool and not a project plan, and it asks that the roadmap stay at the right altitude, which it defines as themes and outcomes rather than tasks.